**How do I check that my new Claude workflow on Google Cloud actually works?**

*First time doing any of this! I added the secrets and committed a workflow that runs Claude Code GitHub Actions through Google Cloud's Agent Platform. Now what? Is there a test command?*

The test is a comment. Open an issue or a pull request in the repository and post a comment that mentions `@claude`. Then go to the repository's Actions tab and watch the workflow run. This check assumes your workflow responds to `@claude` mentions, as the standard provider examples do, and it is the same for Amazon Bedrock and Microsoft Foundry setups. When things are configured correctly, Claude answers with a comment on the issue or pull request where you mentioned it.